The approval for Enterprise Frontier Safeguards (EFS, in beta) that Anthropic grants on an application made from a software vendor's link reaches beyond that vendor's product. It also covers Claude requests that the company sends to Anthropic itself. Those direct requests have their own setup, which follows the Finish setup steps on the main EFS application page, the one titled Apply for Enterprise Frontier Safeguards.